`search-discovery` is a skill of the shopping agent in Anthropic's `anthropics/commerce-agents` GitHub repository, stored at `shopping-agent/skills/search-discovery/SKILL.md`. It covers turning a need the customer has described into a shortlist and a pick. Its description names four such cases: a request with several constraints, a gift, a choice between candidates already in view, and a search that came back empty or sold out. The skill is not needed when one search for the thing the customer named answers the request.